**Did each case get its own environment?**

An eval of a Claude-powered app may depend on every case running in a separate environment. Whether it did is something to verify in the artifacts that the run leaves behind, because an assumption can be wrong. The same care extends to batching and default settings: a serving platform or harness that alters any of them mid-run makes scores from different hill-climbing rounds incomparable. That failure is called letting the platform shift under the loop, and alongside verification its remedy is to keep the runner and its dependencies pinned from first round to last.